**Design note: a read-only organization overview built on the Anthropic TypeScript SDK**

*Goal.* An internal page shows an organization's Academy enrollments, connectors, RBAC (role-based access control) roles and plugin shares. It must change nothing, so it uses only GET methods from the beta namespace `client.beta.organization`. Below, `{ ...params }` is a request's parameters object.

*Panels that need no ID.* Three panels can load as soon as the page opens.

- The enrollments panel calls `academy.enrollments.list({ ...params })`, which requests GET /v1/organizations/academy/enrollments and returns a `BetaAcademyEnrollmentsPageCursor`.
- The connectors panel calls `connectors.list({ ...params })`, which requests GET /v1/organizations/connectors and returns a `BetaConnectorsPageCursor`.
- The roles panel calls `rbacRoles.list({ ...params })`, which requests GET /v1/organizations/rbac_roles and returns a `BetaRBACRolesPageCursor`.

*Views that need an ID.* Three more views load only after the reader picks an item.

- A connector's detail view uses `connectors.retrieve(connectorID, { ...params })`. Its path is /v1/organizations/connectors/{connector_id}, and its result is a `BetaConnector`.
- A role's detail view uses `rbacRoles.retrieve(rbacRoleID)`. Its path is /v1/organizations/rbac_roles/{rbac_role_id}, and its result is a `BetaRBACRole`.
- The shares view works per plugin, through `plugins.shares.list(pluginID, { ...params })`. Its path is /v1/organizations/plugins/{plugin_id}/shares, and its result is a `BetaPluginSharesPageCursor`.

*Consequence for shared helpers.* The two `retrieve` methods differ in shape. The connector method has a parameters object after the ID, while the role method's signature contains the ID alone, so a generic detail loader should not pass the same arguments to both.